A game developer already has Claude Code open in his terminal when he remembers that a cloud task he started earlier should be ready to pick up. His usual routine is to quit, return to the shell, and relaunch with a different flag.

He can stay where he is. Inside an existing Claude Code CLI session, the `/teleport` command opens the picker for cloud sessions, which are sessions running on cloud infrastructure. A shorter alias does the same thing:

```
/teleport
/tp
```

The picker is the one that `claude --teleport` shows from the command line, but it appears without restarting Claude Code. The teleport requirements still apply: changes committed or stashed when prompted, a checkout of the same repository rather than a fork, and the same claude.ai account as the cloud session.